**Diagnosing end-customer attribution errors on Anthropic-hosted Foundry**

Claude requests that return `400` `invalid_request_error` once you add an end-customer ID have a cause specific to Microsoft Foundry deployments hosted on Anthropic. After ruling out a malformed ID, look at which organization created the customer's record and which organization holds the Foundry resource. Validation runs on every request to these deployments, and a missing link between those two organizations can make the user profile ID check fail.